**The `routine_fire` response**

`routine_fire` is the `type` of the JSON body returned by a successful POST to the `/fire` endpoint of a Claude Code cloud scheduled task (formerly a routine). The body identifies the new session by ID and URL:

```json
{
  "type": "routine_fire",
  "claude_code_session_id": "session_01HJKLMNOPQRSTUVWXYZ",
  "claude_code_session_url": "https://claude.ai/code/session_01HJKLMNOPQRSTUVWXYZ"
}
```

Opening the session URL in a browser lets you watch the run in real time, review changes, or continue the conversation manually. The response shape may change while the feature is in research preview.